A site reliability engineer at a media company wants traces from the Claude Office add-in to land in the monitoring collector her team already runs. Her collector listens for both gRPC and HTTP, and she needs to know which one to point at.

The `otlp_endpoint` manifest key, set through the `claude-for-msft-365-install` plugin, routes the add-in's OpenTelemetry traces to a collector the customer operates. She enters the collector's base HTTPS URL only, since the add-in appends `/v1/traces` itself and posts using OTLP/HTTP. gRPC isn't supported, because the add-in runs inside a browser WebView, so the HTTP side of her collector is the one to use. If the key is left unset, no custom collector is configured.